Graham, a hobbyist building a model-railway timetable app on a Pro plan, has worked with Sonnet 4.6 for months. He opens the `/model` picker in Claude Code, can't find it, and wonders whether he has to give it up mid-project.

Anthropic removed Sonnet 4.6 from the model list for Pro, Max, and Ultra plans on December 17, 2026. People on those plans who can't select it with `/model` can keep using it by naming it when they start a session:

```bash
claude --model claude-sonnet-4-6
```

Graham should launch this way even if he once saved Sonnet 4.6 as the model in his user settings, because Claude Code might change that saved setting to the `sonnet` alias, which gives Sonnet 5.6 on the Anthropic API. Running `/status` shows which model the session is on.